Two surprises can come up while connecting GitHub to Claude Code cloud sessions from a terminal. One is a warning that going ahead replaces the connection your cloud sessions use, which appears because you linked GitHub through the browser earlier. The other is the browser onboarding flow opening in place of the terminal connection, which happens when the GitHub CLI (`gh`) isn't installed or isn't authenticated. Both behaviors belong to the `/web-setup` command in the Claude Code CLI.